**Q: If the release Claude finds is over 90 days old, Anthropic's earnings-analysis skill makes it halt. Have I got that right?**

You have. That is one of seven red flags listed at the end of Step 2 (Gather Earnings Materials), and the earnings-reviewer plugin's skill says to stop if any one is true. The other six are: Claude did not actually search for or access the earnings materials; it is working from memory or training data instead of current documents; it cannot state the exact date of the release; the transcript date does not match the release date; the materials show different quarters, such as a Q3 release with a Q2 transcript; or it grabbed the first result without verifying the date.